**How do I tell a Claude Managed Agents agent what kind of worker it's supposed to be, say a careful code reviewer?**

Describe the role in the `system` field, the system prompt, of the body you send to `POST https://api.anthropic.com/v1/agents`. It is a top-level field beside `name`, `model` and `tools` under the `managed-agents-2026-04-01` beta. For a reviewer running on `claude-opus-5-6`, the relevant part of the body looks like this:

```json
{
  "name": "Code Reviewer",
  "model": "claude-opus-5-6",
  "system": "You are a senior code reviewer. Be thorough and constructive."
}
```

That one string covers both the role (senior code reviewer) and the desired behavior (thorough, constructive). Create the agent first, then start a session that refers to the returned ID, such as `agent_abc123`.